Writing `Model.of(...)` by hand is not always necessary when building a Claude API request with the Anthropic Java SDK. `Model` is an enum-like class whose `of(String)` factory accepts any string, and the builder can perform that conversion for you. The two fragments below, which use a placeholder model name, are equivalent. The shorter one uses the builder method's `String` overload, a convenience that methods taking enum-like types often provide.

```java
MessageCreateParams.builder().model(Model.of("some-new-model"));
MessageCreateParams.builder().model("some-new-model");
```